**`create_pull_request`: the GitHub MCP tool that finishes a repo job**

`create_pull_request` is a tool of the GitHub MCP server, and it is how an agent in Claude Managed Agents (Anthropic's hosted agent service) opens a pull request. It comes last in a three-step pattern. The agent first edits files inside its `github_repository` mount, then pushes the branch with the `bash` tool, and finally calls `create_pull_request`. The mount cannot do that final step, because it is filesystem-only. An agent config for PR work therefore declares the GitHub MCP server in addition to mounting the repository.